Before a Monday leadership meeting, a head of platform engineering needs to know how many of her developers are really working with Claude Code and what they do with it. The Claude Enterprise admin console answers this. On July 2, 2026, Anthropic announced two new Claude Code tabs there, one focused on usage and one on value.

Her question belongs to the usage tab. It shows active developers, session counts and top commands across the organization, and it is updated daily. Active developers tells her how many people are using Claude Code, session counts show how much, and top commands show what they run most. If the meeting turns to what that activity is worth, she can switch to the second tab, which covers value.